The lockout check on `POST /v1/organizations/ip_allowlist` (Claude Admin API, beta) is narrow. It verifies only that the new list still contains the address the request was sent from, and it runs only while the allowlist is on. Ranges used by other people and systems get no such protection. Removals carry a further risk: a range that is over the allowlist limits can't be added back once it has been taken off.